A high school chemistry teacher, Mr. Okafor, would like Claude to find last year's lab handouts in his school OneDrive. He has picked **Work or school account**, entered his school login, and confirmed that his Microsoft 365 license is active. Sign-in fails anyway.

Claude reaches OneDrive through the Microsoft 365 connector, which uses the access that the person's own Microsoft account already has. Among the checks for a failed sign-in to this connector is one that concerns the browser: try a different browser, or clear cookies and cache and then sign in again. Mr. Okafor has a second browser installed on his laptop, so he opens Claude there and repeats the connection. Had he only one browser, he would clear its cookies and cache before making a fresh attempt.